Over the weekend, a greenhouse-monitoring company lets a Claude agent clean up sensor-import scripts while the office is empty. Now and then a tool call stops and asks for a decision, and the developer must settle what the PHP code replies when no one is there.

This comes from the `auto` permission policy in Claude Managed Agents, under which a tool call can pause for approval. The application's event loop, the code reading the session's event stream, is what answers. With no person watching the run, the answer should be `deny`. Replying `allow` to every paused call is never the right approach.

In the PHP SDK, under the `beta` namespace, a paused call shows up as an `agent.tool_use` or `agent.mcp_tool_use` event where `$event->evaluatedPermission === 'ask'`. The loop sends its decision through `$client->beta->sessions->events->send()`.